**Q: I'm wiring up `query()` in the TypeScript Agent SDK and want the plumbing options: choosing the JS runtime, cancelling a run, turning on betas, and reacting to events. What are they called?**

All of these sit in the `Options` object:

- `executable` picks the JavaScript runtime: `'bun'`, `'deno'` or `'node'`. It is auto-detected by default.
- `executableArgs` (`string[]`, default `[]`) passes arguments to that executable.
- `abortController` takes an `AbortController` for cancelling operations and defaults to `new AbortController()`.
- `betas` (`SdkBeta[]`, default `[]`) enables beta features.
- `hooks` (default `{}`) registers hook callbacks for events, mapping each `HookEvent` to an array of `HookCallbackMatcher`.

```typescript
import { query } from "@anthropic-ai/claude-agent-sdk";

const abortController = new AbortController();

for await (const message of query({
  prompt: "Hello",
  options: { executable: "node", abortController },
})) {
  console.log(message);
}
```

Creating the controller yourself, as above, gives your code a handle for cancelling.